**I'm new to this, so bear with me. The KYC Screener plugin has something inside it that's also called kyc-screener. What does that part do, and is it only for brand-new clients?**

The kyc-screener component of the KYC Screener plugin, listed on the Claude marketplace, covers four jobs. It parses an onboarding document packet, runs the firm's KYC/AML (know your customer and anti-money laundering) rules engine, screens against sanctions and PEP (politically exposed person) lists, and flags gaps for escalation. It isn't limited to new clients: the listing says to use it for new-client onboarding or for periodic refresh. The plugin also includes the skills kyc-doc-parse, kyc-rules and xlsx-author.